**Q: Can I leave Scope blank on a Claude Desktop managed MCP server?**

Often, yes. When **Scope** is empty, Claude Desktop requests the scopes that the server advertises. You must fill it in when the entry uses **Tenant ID**, **Omit resource parameter**, **Auto-connect**, or **Auto-connect with your identity provider**. In all other cases it is optional. The value is a space-separated list of the scopes for the authorize request, which is the request sent to the identity provider at sign-in. You'll see **Scope** in the Enterprise Admin Console once the server's **OAuth** menu is set to **Bring your own client**.